**`workflow_run.status_running` after a budget pause**

`workflow_run.status_running` is an event that a Claude Managed Agents (beta) session emits when work resumes after a budget pause, meaning a stop caused by the tracked list cost reaching the session's budget. One such event is emitted for each workflow run that the budget paused. The resumption does not cover runs that an interrupt paused: those stay paused after the budget is raised above the consumed list cost or removed.